**The slow reply after lunch**

All morning, Claude Code answers Fatima quickly while she builds an inventory tool for her bookshop. She takes a long lunch, sends one small question on her return, and waits noticeably longer. The reply after that is quick again.

The prompt cache expired while she was away. Claude Code's requests normally reuse a cached prefix, the unchanged start of the request that the API has already processed. Cached prefixes expire after a period of inactivity. Each request that hits the cache resets the timer, so the cache stayed warm as long as Fatima kept working. After a long enough gap, the next request recomputes the full input and re-establishes the cache, which is why the first turn back was slower. The gap that the cache survives is set by its time to live (TTL), either five minutes or one hour.